**Token's in. Is that all Claude Tag needs for HubSpot?**

*First time doing this. I added the HubSpot connector with our token. Someone mentioned a plugin too, but isn't the connector enough?*

Add the plugin as well. The Claude Tag HubSpot connector should be paired with the HubSpot plugin from Anthropic's plugin marketplace. The two do different jobs: the connector gives Claude its credential for HubSpot's HTTP API, and the plugin is what lets Claude know how to call that API. When the connect form offers to include the HubSpot plugin, leaving that box selected takes care of it. If it wasn't offered, add the plugin on the Skills and plugins tab of the Claude Tag admin settings.